A weather-alert startup operates several Google Kubernetes Engine (GKE) clusters. Its developer wants Claude API access to depend on where a pod is running, so that only the production environment gets in, and matching on the account alone does not express that.

The startup uses Workload Identity Federation (WIF), in which a federation rule governs the exchange of a Google identity token for a short-lived Claude API access token. With GKE Workload Identity, a token requested with `format=full` also includes three claims: `google.compute_engine.project_id`, `google.compute_engine.zone` and `google.compute_engine.instance_name`.

To scope access to a specific cluster or node pool, he references these claims in the rule's `condition` matcher. That matcher is a Common Expression Language (CEL) expression, for example:

```text
claims.google.compute_engine.project_id == "my-project"
```

This example tests the project ID, and the zone and instance name claims can be referenced in a condition too. The pods should request `format=full` so that the claims are present.